Marek is building a Rust chatbot that lets a library's staff query a catalogue tool. He has to choose how the program talks to Claude, and he wonders whether a plain HTTP client is too low-level for the job.

The Rust version of the Model Context Protocol (MCP) tutorial "Build an MCP client" (docs version 2026-07-28) chooses the plain route on purpose. It calls the Anthropic Messages API directly with the `reqwest` crate:

```toml
reqwest = { version = "0.13", features = ["json"] }
```

A direct call keeps the content blocks of each reply verbatim. Content blocks are the pieces that make up a reply. Keeping them intact matters when a reply contains a signed thinking block, one that carries a `signature` field. The tutorial's model, `claude-haiku-5-5`, may think before answering, and the client sends each assistant turn back unchanged on the next request.